**Hooks in the Claude Agent SDK**

Hooks let a developer intercept, modify or block tool calls before they run in the Claude Agent SDK, the Python and TypeScript package that embeds Claude Code's agent loop in an application. They apply at the step of the loop where the SDK executes the tools that Claude has requested, which gives application code a say over a call ahead of its execution.